A finance team lead is deciding how closely his staff should check AI-produced work, and he has noticed that some requests come back far less useful than hoped.

Larisa Cavallaro, AI Automation Engineer at Zapier, spoke to both points about Claude Cowork in Anthropic's Zapier Q&A. She said trust is task-dependent: people relax the review loop for familiar work and keep review for novel or high-stakes work. On weak results, she named two mistakes. The first is underestimating scope, and the second is being vague about the output. Her remedy: "When you tell it exactly what you need to do with the result, not just what to produce, it will return something far more useful than you expected." For the finance lead, that could mean saying a summary is for a budget meeting decision, along with what it should contain.